Seats sell out mid-conversation in a theater's ticketing chatbot, and the booking function raises an exception. The developer goes looking for a special failure message type to send to Claude, planning a separate code path for it.

No separate path is needed on the Claude API. A failed call is reported in the same `tool_result` block that carries a success, with the same `tool_use_id` linking it to Claude's request. The content holds the error message, and the flag `is_error: true` is the only difference. In Python, where `block` is the `tool_use` request and `run_tool` is the theater's function:

```python
try:
    result = run_tool(block.name, block.input)
    tool_results.append({
        "type": "tool_result",
        "tool_use_id": block.id,
        "content": json.dumps(result),
    })
except Exception as exc:
    tool_results.append({
        "type": "tool_result",
        "tool_use_id": block.id,
        "content": str(exc),
        "is_error": True,
    })
```

Given the flag and the text, `claude-opus-5-6` can retry with corrected input, ask the customer for clarification, or explain the limitation.